The HMAC-SHA256 signature in Zoom RTMS is required by both WebSocket handshakes. RTMS uses two connections between Zoom's backend and a developer's server: a signaling WebSocket for authentication and session control, and a media WebSocket for audio, video, screen share, transcript and chat data. The RTMS connection architecture guide in the partner-built Zoom plugin (GitHub repository anthropics/knowledge-work-plugins) states that the signaling handshake and the media handshake each need this signature.

```javascript
const signature = crypto.createHmac('sha256', clientSecret)
  .update(message)
  .digest('hex');
```